**Ref-only and coordinate-only browser actions**

Filling in a form control, uploading a file and scrolling to an element all need an element reference like `{"type": "ref", "ref": "ref_2"}` in the Claude API's browser use tool (`browser_toolset_20260801`); the members are `form_input`, `file_upload` and `scroll_to`. The similarly named `scroll` is the opposite and takes only `x` and `y` viewport pixels, as do `mouse_move`, `left_mouse_down`, `left_mouse_up` and both the `from` and `target` of `left_click_drag`. Clicking and hovering work either way, through `left_click`, `right_click`, `middle_click`, `double_click`, `triple_click` and `hover`.